To have `claude-sonnet-5` implement backend features while asking `claude-opus-5-6` for guidance on major design decisions, define a Claude Managed Agents (beta) agent with two models. The top-level `model` names the worker. The model it consults mid-turn, called the advisor, goes under `advisor` in a `multiagent_20261001` block, a setup that Amazon Bedrock does not support. In Python, the whole definition is one call to `client.beta.agents.create`:

```python
agent = client.beta.agents.create(
    name="Backend engineer",
    model="claude-sonnet-5",
    system="You implement backend features end to end. Consult the advisor before major backend design decisions.",
    multiagent={"type": "multiagent_20261001", "advisor": {"type": "enabled", "model": "claude-opus-5-6"}},
)
```